**Which error codes should I handle when updating an external key?**

*My handler only looks at the HTTP status when the external key update fails. Is there something more specific I'm missing?*

Yes. The Claude API's Update External Key endpoint (`POST /v1/organizations/external_keys/{external_key_id}`) can return two specific error codes, which you read from `error.details.error_code` in the response body:

- `external_key_in_workspace_policy`, which comes with HTTP status 400
- `sandbox_egress_restricted`, which comes with HTTP status 403

These two are in addition to the general HTTP errors, which any method of the API can also return. Your handler should therefore inspect `error.details.error_code` to recognize these cases and keep its status-based handling for the general errors.